**My `.zshrc` exports `ANTHROPIC_API_KEY`. I figured a freshly exported `ANTHROPIC_AUTH_TOKEN` overrides it for Anthropic's SDK and the `ant` CLI, since it was set later. Right?**

Order of setting doesn't decide it. As long as `ANTHROPIC_API_KEY` is set, the SDK and the `ant` CLI use the key and not the token. Remove the key from that shell first:

```bash
unset ANTHROPIC_API_KEY
export ANTHROPIC_AUTH_TOKEN=$(ant auth print-credentials \
  --profile admin --access-token)
```

This example exports the access token of a profile named `admin` that you've already signed in under. With the key unset and the token exported, the SDK and the CLI in that shell send the token on every call. Which `ant` profile is active makes no difference there, so switching profiles won't stop that shell from sending the exported token.